`cleanup()` releases the resources of the Python client in the 2026-07-28 Model Context Protocol (MCP) client tutorial by closing `self.exit_stack`, the `AsyncExitStack` that keeps the server connection open. `main()` calls it in a `finally` block, so it also runs after an error. Separately, the entry point restores the default `SIGINT` handler before `asyncio.run(main())` so that Ctrl-C exits at once; without that line, Python waits for the thread blocked in `input()`.

```python
async def cleanup(self):
    """Clean up resources"""
    await self.exit_stack.aclose()
```

```python
if __name__ == "__main__":
    signal.signal(signal.SIGINT, signal.SIG_DFL)
    asyncio.run(main())
```